The Atlassian connector for Claude lists six general tools in addition to those named for a specific app such as Jira, Confluence or Loom:

- `atlassianUserInfo`
- `getAccessibleAtlassianResources`
- `discover`
- `executeRead`
- `executeWrite`
- `executeDestructive`

They are the first six entries on the tool list of the connector's Claude marketplace page. The connector itself is Atlassian's Rovo MCP Server.